**`code_execution_20260120` and 20260318 web fetch in the Anthropic Java SDK**

`code_execution_20260120` is a code execution tool version that the Anthropic Java SDK began supporting in version 2.42.0, released on 2026-06-18. The 20260318 version of the web fetch tool was added in a separate release, version 2.45.0, which came out on 2026-06-29.